Hackathon participants ask a mentor bot about frameworks and AI models. It runs Claude Fable 5.1 at `low` effort with a search tool, yet it describes half-familiar products confidently, and out of date, without looking them up.

A system prompt nudge helps: tell the model that recognizing a name differs from knowing its current state.

```text
When a query centers on a name you do not confidently recognize, or recognize from a fast-moving area like AI models and developer tools where the landscape shifts within months, the name itself is the thing to verify: search before answering, and include the name as the user wrote it in at least one query alongside any reformulations. This holds even when you have some background on it — partial background is exactly what makes an out-of-date answer sound authoritative, so familiarity is not a reason to skip the search.
```

It covers unfamiliar names and names from fast-moving fields, even when Claude Fable 5.1 partly knows them. At least one query must carry the name exactly as the participant typed it; reworded queries can accompany it.